**What should I have ready before filling in the manual GHES form for Claude Code?**

Create the GitHub App on your GitHub Enterprise Server (GHES) instance first, because most fields come from it. The **Add manually** form, the alternative to the guided redirect flow on Team and Enterprise plans, asks for these details:

- A display name for the connection
- The GHES hostname, with an optional port
- The app's ID
- The app's client ID
- The app's client secret
- The app's webhook secret
- The app's private key

Two more inputs are optional: a custom CA certificate and read replica hostnames. Keep the webhook secret handy after you save, since the app's webhook settings on GHES must use the same secret that you typed into the form.